# How to Check, Change and Remove a Group's Claude Code Managed Settings

These steps use the beta Claude API's organization endpoints for the Claude Code managed settings of RBAC Groups. In each path, `{rbac_group_id}` stands for the identifier of the group being worked on.

**1. Find out which groups have settings.** Call List RBAC Group Claude Code Managed Settings. The RBAC Groups that have Claude Code managed settings come back with the highest-precedence group at the top.

```
GET /v1/organizations/claude_code/managed_settings/rbac_groups
```

**2. Read the group's current settings.** Get RBAC Group Claude Code Managed Settings retrieves what a single group has now.

```
GET /v1/organizations/claude_code/managed_settings/rbac_groups/{rbac_group_id}
```

**3. Write the new settings.** Set RBAC Group Claude Code Managed Settings is a POST to the same group path. One endpoint covers both cases: it creates the group's Claude Code managed settings or replaces them.

```
POST /v1/organizations/claude_code/managed_settings/rbac_groups/{rbac_group_id}
```

**4. Remove the settings when the group should no longer have them.** Delete RBAC Group Claude Code Managed Settings has two effects. It deletes the group's Claude Code managed settings, and it also takes the group out of `rbac_group_order`.

```
DELETE /v1/organizations/claude_code/managed_settings/rbac_groups/{rbac_group_id}
```

Steps 2, 3 and 4 share an identical path, so the HTTP method alone decides whether the group's settings are retrieved, written or deleted. Only step 1 omits the group identifier.